A craft brewery's tool writes tasting notes for beer labels. To make every note open with "Pours a", the developer places those words in an `assistant` message at the end of `messages`, a technique called a prefill. On `claude-opus-5-6`, the Messages API answers with a 400 error, and the developer wonders whether pinning an older API version would restore the old behavior.

It wouldn't. The model determines prefill support, and the API version plays no part. Only Claude 4.5 and earlier models accept a request that ends in a prefill, and only while the model isn't retired on the platform in use. Every other model returns the 400 error.

The fix for `claude-opus-5-6` is to finish `messages` with a `user` message and describe the desired opening in the `system` field. That instruction doesn't guarantee the opening words, so the tool checks the returned text in code.